**Worked example: reading an artifact move**

Dana owns a Claude artifact that sits in a folder called Drafts. Her colleague Omar moves it to a folder called Launch. Neither folder is inside another. Drafts is individually shared with Ana and Ben. Launch is individually shared with Chloe, and with Ben at a higher access level than Drafts gave him.

The Compliance API activity feed (`GET /v1/compliance/activities`) records this as `claude_artifact_moved`, the type used when an artifact goes into, out of or between folders, whoever moves it and whether or not a folder is shared. When the values can be determined, the fields read as follows.

| Field | Value | Reason |
|---|---|---|
| `previous_parent_claude_artifact_folder_id` | the `cfld_...` ID of Drafts | folder before the move |
| `parent_claude_artifact_folder_id` | the `cfld_...` ID of Launch | folder after the move |
| `moved_by_owner` | false | Omar is not the owner |
| `member_gained_count` | 1 | Chloe, shared only afterward |
| `member_lost_count` | 1 | Ana, shared only beforehand |
| `member_raised_count` | 1 | Ben's level is higher |
| `member_lowered_count` | 0 | nobody's level is lower |

Had Dana moved it herself, `moved_by_owner` would be true. Had the artifact ended up in no folder, the parent ID would be absent. The previous parent ID is absent when there was no earlier folder or when it could not be determined.

The counts consider the holding folder and any folders containing it. People reached only through a group or organization-wide sharing are left out of the gained and lost counts, so a zero there does not prove that access stayed the same, and Ana may still have access another way. All four counts are absent when they could not be determined.

If the artifact leaves its folder through another event, such as its own deletion or an account's erasure, a move might not be recorded.